Diego, a support engineer, sees the line `Called slack 3 times` in his Claude Code session and has no idea what those calls did. He also wants to know when each reply arrived and which model wrote it.

`Ctrl+O` toggles the transcript viewer, which answers all three questions. It displays detailed tool usage and execution, and each assistant message carries a timestamp and the model used. It also expands lines that are collapsed by default. MCP calls, like his Slack line, are one example. Messages from his other sessions, normally a one-line `Message from @<sender>` preview, are another.

If he uses fullscreen rendering, pressing `?` inside the transcript viewer lists the shortcuts available there. Pressing `Ctrl+O` again toggles the viewer off.